Before a hand-written tool loop in the Anthropic Java SDK calls the beta messages API again, the conversation gains two messages. Claude's reply goes in first, exactly as received and with any thinking blocks left in place. All the tool outputs follow together in a single user message, where every tool call (`tool_use` block) has a matching `tool_result` block. On the request builder `createParamsBuilder`, `addMessage` handles the reply and `addUserMessageOfContentBlockParams` handles the list of results.

```java
createParamsBuilder.addMessage(response);
createParamsBuilder.addUserMessageOfContentBlockParams(toolResults);
response = client.beta().messages().create(createParamsBuilder.build());
```